**How fast does flipping Enforce verdicts off take effect? Can I shut the server down the same second?**

Give it a short wait. When you turn **Enforce verdicts** off on the Inference hooks settings page of your Claude Enterprise organization, all checks stop within about a minute, and after that nothing more goes to your AI security server (the endpoint that returns allow or deny verdicts). Requests already in flight complete under the old setting.

The settings page stays available, which makes this switch the right way to pause enforcement while you work on the server. Enforcement stays off until you turn **Enforce verdicts** back on yourself.